Anthropic's oncall-kit includes, in its fictional runner-infra triage example, a row about cron jobs. If CI jobs die at a consistent wall-clock time and a cron such as cleanup or image GC (garbage collection) fires at that time, it usually means the cron is killing or starving live jobs. The step is to correlate the cron schedule and propose rescheduling it. The example marks this row as unverified, with the provenance `(seen 1×, unverified: INC-125)`.